A booking company gives every venue its own subdomain, and Tomás shows those venue pages inside the company's interactive panel in Claude. The venue pages load, but the main page at `example.com` stays blank.

The panel is an MCP App view, and the sites it frames are declared in `_meta.ui.csp.frameDomains`. Tomás declared only `https://*.example.com`. That wildcard covers hosts below the domain and never the bare host, so `example.com` needs a separate entry:

```json
{
  "_meta": {
    "ui": {
      "csp": {
        "frameDomains": ["https://*.example.com", "https://example.com"]
      }
    }
  }
}
```

His connector has a Verified listing in the Connectors Directory, so the listing has to allow the new origin before it can load. A wildcard can also carry a port, as in `https://*.example.com:8443`. If Tomás ran a custom connector, meaning one that a user adds to Claude by URL, he would have to declare each site with no wildcard.